A dedicated realm, a mandatory `platform` claim, and one user per agent or subagent can look like unrelated chores in a Keycloak setup for self-hosted Claude Managed Agents. They share a cause. The deployment signs workload authorization grants, and Keycloak accepts them without validating three values. The realm covers for the missing `resource` check, the claim covers for the missing `typ` check, and the per-agent users cover for the missing `agent_id` check. Omitting any step of the setup leaves a check uncovered, so none is optional.